Medgate's three-month Claude Code pilot delivered results in multiple technology areas, according to Anthropic's case study on the European telemedicine provider. Three areas are named: analytics platforms that process patient interactions, backend systems, and complex integrations with external healthcare systems. Medgate ran the pilot together with the consulting firm OWT.